Priya runs finance operations at a logistics company and keeps a spreadsheet of the spending caps set on her organization's Claude usage. Every few weeks she retypes it by hand, and it is out of date soon after. She wants a script to read the caps directly.

The Claude API has an endpoint for this, List Spend Limits: `GET /v1/organizations/spend_limits`. It lists the organization's spend limits, so her script can rebuild the spreadsheet from the response. The endpoint is in beta, and every request must send the value `spend-limit-reads-2026-09-26` in the `anthropic-beta` header:

```
anthropic-beta: spend-limit-reads-2026-09-26
```

If Priya's company is a Claude Console organization, one more step comes first: listing its limits is in an early access preview, and she requests access by contacting her Anthropic account team.